Between calls, a sales rep has three small chores. A prospect wants a link to pick a time, tomorrow's meeting has to move, and this morning's contact never turned up.

Reps have their own set of abilities in the LeanData MCP, the Claude marketplace plugin that connects Claude to LeanData Orchestration and Scheduling. They can get their booking links, check their availability, and look up their meetings. They can also reschedule or cancel a meeting, or request a credit for a no-show.

For the link, the rep can use the example from the plugin's listing: "Give me my booking link for the 30-minute intro meeting." She then asks Claude to reschedule tomorrow's meeting and to request a credit for the no-show. Requesting is the rep's part; approving credit requests appears among the things admins can do.